**Worked example: retiring a finished project's workspace**

An organization on Claude Platform has finished a prototype that ran in its own workspace, named Prototype. An admin wants to shut it down in the Claude Console and works through the consequences first, because archiving a workspace cannot be undone.

*Which keys are affected?* Within seconds of archiving, every Developer API key created for Prototype is archived too. Keys scoped to the organization, which choose a workspace on each request, lose the ability to act in Prototype. The admin therefore checks that no running service still uses a Prototype key or targets that workspace with an organization-scoped key.

*What remains afterward?* Archiving deactivates the workspace and keeps its historical data for reporting. The Admin API, which manages workspaces programmatically, continues to list Prototype's keys and marks them as archived.

*Is this an ordinary workspace?* Two workspaces need special care. The default workspace cannot be archived at all, nor renamed or deleted. The Claude Code workspace can be archived, but doing so stops members of the organization from signing in to Claude Code through Console billing. Prototype is neither.

*Would a rename be enough?* If the team only wanted to reuse the workspace under another label, the admin could select it from the list, open **More actions** (three dots), choose **Edit details**, change the name or color, and save.

The project is over, so the admin opens Prototype's **More actions** menu and selects **Archive workspace**.